**The lowest-overhead way to give Claude Code a tool**

MCP servers place a listing of tool names in context in Claude Code, even with their full definitions deferred by default. An option that avoids any per-tool listing is a command-line program, which Claude is able to execute directly. For that reason the recommended choice, wherever one exists, is a CLI tool; examples include `gh`, `aws`, `gcloud`, and `sentry-cli`.